`history.md` is the event log kept for each matter by the matter-workspace skill in the privacy-legal plugin of Anthropic's claude-for-legal repository. It is append-only, with the most recent entry at the top. A new matter's log is seeded from this template:

```markdown
# History: [Client] — [short description]

Append-only event log. Most recent at top.

---

## [YYYY-MM-DD] — Matter opened

Intake completed. Slug: `[slug]`. Status: active.
```

The opening entry also has room for any initial context worth preserving beyond `matter.md`, the file that describes the matter.